**Does a permission rule covering all Bash commands also apply when Monitor watches a WebSocket?**

It does in Claude Code 2.1.319, which changed Monitor's WebSocket watch to follow a rule on every Bash command. The result depends on the kind of rule:

- **Deny rule:** the WebSocket watch is refused.
- **Ask rule:** you get the permission prompt. An allow on Monitor no longer skips it, and neither does bypass mode or auto mode.

So if you require a prompt for every Bash command and separately allow Monitor, expect to be asked before a WebSocket watch starts. Running in bypass mode or auto mode gives the same prompt under that ask rule.